**Q: I'm new here. I signed up for Claude Console on my own and can't find where to make an Admin API key for the Rate Limits API. My company also has a claude.ai Team plan. Can I use that instead?**

Neither works as it stands. An individual Claude Console account can't create an Admin API key, and the Admin API, which includes the Rate Limits API, isn't available to organizations on the claude.ai Team plan.

You need a Claude Console organization. If your company already has one, you can use the Admin API with that organization. If you want to continue from your individual Console account, first set up an organization on the Organization settings page in the Claude Console, at `platform.claude.com/settings/organization`.